**Working out what a full eval of a Claude app will cost**

To price a full eval of a Claude application, a developer needs measured token consumption to scale up. Historical logs may look like a convenient place to find it, but surveying them is not the recommended method. The measurement should come from actually running the eval on a small scale and reading the `usage` values that result; multiplying those values gives the estimate for the whole set. That small measured run is the pilot.